Relocating a single value updates the structured outputs parameter in a request body moving from Claude Opus 4.1 or 4.5 to Claude Opus 5.6. Left in the deprecated `output_format`, the value draws a 400 error unless the `structured-outputs-2025-11-13` beta header is added. The new location is spelled `OutputConfig.Format` in C# and Go, `outputConfig.format` in Java and PHP, and `output_config.format_` in Ruby. Its general name is `output_config.format`.